**Q: Is it `credential_exposure` or `credential-exposure`? I'm writing a switch on `content_scan.reason` for the Claude Enterprise Plugins API and have seen both.**

Both are real, and a request header decides which one you receive. A request carrying the beta header `anthropic-beta: ce-plugins-2026-09-01` gets `content_scan.reason` values written with hyphens, such as `credential-exposure`. Without it, the value uses underscores: `credential_exposure`.

You may be sending that header without knowing it, since some releases of the SDK and the `ant` CLI add it automatically. Upgrading to a release that doesn't send it changes the values that come back. Normalizing before you compare handles either spelling, for example in Python:

```python
reason = reason.replace("-", "_") if reason else None
```